Volunteers at a food bank type descriptions of partner systems into a multi-line text box, and a script passes that text along as the label for each login that Claude uses. Some submissions fail: one spans two lines, one is empty, and one includes a pasted string beginning `sk-ant-`.

All three break the rules for `display_name`, the required string that names a credential in a Claude Tag Bundle. The Claude Tag API (beta, for Claude Enterprise organizations only) expects a name on a single line. It refuses a blank name, and it refuses any name with `sk-ant-` in it. Because a refused field makes the API store nothing, none of those credentials was added.

A single-line input fixes the first case, and two checks before sending fix the others. A value such as `Partner inventory feed` meets every rule.